**Answers delivered as Claude wrote them**

Customers put questions to an assistant in their own phrasing, and Claude's replies reach them unchanged. Those two behaviors decide the classification, even when the assistant deals with just one field, such as legal research. Claude Platform treats that assistant as a promptable offering. The non-promptable label is for offerings whose product reliably limits the instructions, the output, or both, and specializing in a field doesn't meet that bar here.